**Why a custom or `nullable` keyword can trigger a 400 error from Claude**

A 400 error on an OpenAI SDK request to the Claude API may trace back to the `response_format` schema. Apart from Claude 5.5 and earlier models, Anthropic's OpenAI SDK compatibility layer rejects keywords that JSON Schema doesn't define, a custom `x-order` being one example. One nonstandard keyword gets through in some positions: enums, arrays, booleans, numbers and strings may be marked `nullable`. Placing `nullable` on an object, inside `allOf`, or beside `$ref`, `allOf` or `anyOf` brings the 400 error.